**Code review: a script that reports on a Claude Tag Bundle**

The change under review adds a shell step that calls the Claude API's beta Get Bundle endpoint. A Claude Tag Bundle is a named set of access that Claude can use in a Slack channel or workspace. The author's stated aim was to print the Bundle's domains and credentials, secrets included, and to log "forbidden" on any 403.

```bash
curl https://api.anthropic.com/v1/organizations/claude_tag/bundles/$BUNDLE_ID \
    -H 'anthropic-version: 2026-10-21' \
    -H 'anthropic-beta: experimental-claude-tag-2026-10-21' \
    -H "Authorization: Bearer $ANTHROPIC_API_KEY"
```

**Comment 1, the request.** This call is well formed. The URL, the two `anthropic-` headers, and the API key passed as a Bearer token in `Authorization` all match the example request for Get Bundle.

**Comment 2, the endpoint choice.** The response will not contain domains or credentials, since Get Bundle excludes what a Bundle grants. Call List Bundle Domains and List Bundle Credentials for those. Should the report later cover Plugins or repositories, Get Bundle Plugins and Get Bundle Repositories return them.

**Comment 3, secrets.** Remove that column from the report. List Bundle Credentials returns credentials with no secret attached.

**Comment 4, error handling.** Logging only "forbidden" discards useful information. Four distinct codes arrive with status 403: `api_key_scope_missing`, `claude_tag_writes_not_enabled`, `compliance_configuration_restricted`, and `organization_level_scoped_api_key_required`. Print `error.details.error_code` from the response body so they can be told apart. Add a fallback branch as well, because the API's general HTTP errors can also come back from this call.